**Recording who owns an automated job**

Forty automated agent jobs run at the retailer where Kwame is a platform administrator. He tracks each one's purpose and owning team in a separate spreadsheet, which keeps drifting out of date.

The Claude API lets him store that information on the Managed Agents deployment itself, which is the configured agent instance created with the beta endpoint `POST /v1/deployments`. The optional `description` says what the deployment does in up to 2048 characters. The optional `metadata` holds arbitrary string key-value pairs, limited to 16 pairs, with keys up to 64 characters and values up to 512 characters.

```json
"description": "Reconciles warehouse stock counts each night.",
"metadata": {
  "team": "inventory",
  "owner": "kwame",
  "tier": "2"
}
```

Because metadata values are strings, the tier is written as `"2"`. The returned deployment object includes both `description` and `metadata`.